The maintainer of a desktop photo-editing app wants an agent to read the project's code repository every Sunday and draft release notes. As a fallback, he plans to upload a spreadsheet of changes and attach that.

Neither input works with a scheduled deployment on a self-hosted Claude Managed Agents server. For these timed runs, the server accepts one kind of resource, memory stores, and one kind of initial event, user messages. A repository is out, and so is an uploaded file.

What he can give the run is a memory store as its resource and a user message as its opening instruction. Apart from those limits, the setup matches the hosted service: point the client at the self-hosted server first, then create the scheduled deployment the same way as there.